Some internal controls over financial reporting work across a whole organization and touch several processes at once. When the `audit-support` skill sorts controls into common types for SOX 404 work, it calls this broad, organization-wide kind an entity-level control. The skill belongs to the finance plugin in Anthropic's `knowledge-work-plugins` repository. It assists with SOX compliance workflows but does not provide audit or legal advice, and it says qualified financial professionals should review all testing workpapers and assessments.